**Q: We may run the commerce-agents shopping agent on a model older than 5.5. Does the Messages API runtime behave the same way?**

No. With a model before 5.5, `shopping_agent_runtime` in anthropics/commerce-agents uses a different loop. The context goes in as a second system block, grounding reads are forced, and the turn ends on its chips, which is handled by `round_closes_turn` in `commerce_common/turn.py`.

That loop also compacts a long `messages` list, and this affects your storage code. When the `turn_complete` event has a nonzero `results_cleared`, the host must store the whole list again. For a comparison of the two loops, read the "Earlier models" section of `docs/deployment.md` in the repository.